**Q: New to IAM conditions. I want to refuse the long-lived kind of bearer token on Claude's `bedrock-mantle` endpoint. How does a policy tell the token types apart?**

It reads a condition key that reports the token's type. Amazon Bedrock bearer tokens (API keys used in place of signing requests) are either short-term or long-term, and on `bedrock-mantle` the key is `bedrock-mantle:bearerTokenType`. Write a Deny statement with these parts:

- **Action:** `bedrock-mantle:CallWithBearerToken`
- **`Resource`:** `*`
- **Condition:** `StringEquals`, requiring that `bedrock-mantle:bearerTokenType` equals `LONG_TERM`

This statement covers `bedrock-mantle` alone. The same token also works on `bedrock-runtime`, so add a second Deny statement with that endpoint's action and key. The policy blocks calls made with long-term tokens, and generating them remains possible.